An independent advisor on a Pro subscription used to pause before each task to decide which part of Claude to open. A friend on a different plan asks him whether the simpler arrangement he has heard about is coming for her too.

Anthropic's Claude for Financial Advisors page explains the change: "Claude Cowork is now just Claude, so you don't have to choose where to get work done." The update is rolling out to Pro and Max plans, with more to follow. The advisor's Pro plan is therefore among those in the rollout. For his friend, Anthropic says that people on a different plan will be walked through the update in the product.